After filming a clip of a client's deadlift progress, a personal trainer gets stuck on the text that goes under the video. Her draft promises results that the clip doesn't show, and it asks viewers to follow, comment, share and book a session all at once.

The Claude marketplace plugin Instagram Reels Skills - Automations.app includes an instruction-only skill named `reels-caption-cta` that addresses both faults. It drafts three things: authentic Reel captions, relevant discovery context, and a single feasible next action. What it drafts is meant to be consistent with the actual video.

For the trainer, consistency with the video means a caption that stays with what the deadlift clip contains. The single next action replaces her four requests with one, and it has to be something feasible.